Before a board consent can be classified or matched to precedent, the action itself has to be pinned down. That means one sentence on what is being approved, plus specifics: an officer's name for an appointment, amount and price for an equity grant, counterparty and contract value for a contract approval. It also means settling the effective date, deciding whether the full board or a particular committee signs, and asking whether any director has a conflict. In Anthropic's claude-for-legal repository, the written-consent skill collects these answers in Step 1, its intake step.